**`start_page_number` and `end_page_number`**

`start_page_number` and `end_page_number` locate a cited passage in a PDF when Claude's citations feature is enabled, for example on Google Cloud's Vertex AI. `start_page_number` is the page where the cited text begins, and `end_page_number` is the page where it ends. Page locations apply to PDF documents; plain text documents get character positions instead, in `CitationCharLocation` objects.